Three agents are on a hotel group's roadmap: one crunches occupancy spreadsheets, one pulls code from a single Git host, and one reads public tourism sites. The developer wants to know what network options exist for the pods that run their commands.

In self-hosted Claude Managed Agents on Kubernetes, `egress.mode` in `cma-values.yaml` sets what sandboxes can reach:

| Mode | Reachable |
| --- | --- |
| `closed` (default) | Your servers and the dispatcher; no DNS server |
| `gateway` | Your servers, the dispatcher, and listed hosts through the egress gateway |
| `publicInternet` | Your servers, the dispatcher, a DNS server, and the public internet |

The dispatcher is the component that gives each session its sandbox pod. Use the narrowest mode in which the agents' commands work, because a prompt injection can make an agent send data to any address its sandbox can reach. For the spreadsheet agent's commands, if they need no network, that is `closed`.